A learner who wants to move from first API calls with Claude to implementing tool use has a five-step path suggested by Anthropic. It begins with API fundamentals and continues with an interactive tutorial on prompt engineering. The third step is real world prompting, the fourth is prompt evaluations, which measure the quality of prompts, and the fifth is tool use. All five courses are kept in one place on GitHub, the repository named anthropics/courses.